Priya runs build infrastructure at a logistics firm. Her team is retiring an old project workspace, and she wants to detach it from a rule that still lists it. Her script sends the organization's Admin API key.

That credential is not accepted for this call. In the Claude API's beta Organization endpoints, the operation is Remove Federation Rule Workspace, which takes the IDs of both the federation rule and the workspace in its path:

```
DELETE /v1/organizations/federation_rules/{federation_rule_id}/workspaces/{workspace_id}
```

The endpoint requires an OAuth access token carrying the `org:admin` scope. Such a token has two possible origins: a workload identity federation (WIF) rule, or this login command:

```
ant auth login --scope org:admin
```

Priya logs in with that scope and changes her script to send the resulting token in place of the Admin API key. Further detail is in the guide "Manage WIF with the Admin API".